The **Sessions** list in the Claude for Government web portal omits IP addresses, locations, device names and browser details. It still shows whether each sign-in is a browser session or an application session, and it shows each start time. Because device information is absent, two browser sessions cannot be told apart by the device they run on.